**A teammate told me to "just use ant" to try out a prompt. What is that, and how do I get it?**

`ant` is the command for Anthropic's CLI. One line installs it:

```bash
curl -fsSL https://platform.claude.com/install/ant.sh | sh
```

To send a message to Claude, run `ant messages create` with a model, a token limit and the message itself:

```bash
ant messages create \
  --model claude-opus-5-6 \
  --max-tokens 1024 \
  --message '{role: user, content: "Hello, Claude"}'
```

Here `--model claude-opus-5-6` selects Claude Opus 5.6 and `--max-tokens` is set to 1024. The `--message` value carries both the role and the content, wrapped in single quotes so that the shell passes it along as one argument.